Confirming that a newly configured workload can authenticate to the Claude Platform comes down to a test command, which is the last part of a setup process that also validates every earlier step. The process configures workload identities for Workload Identity Federation (WIF), Anthropic's alternative to static API keys. Developers find it as a guided setup flow in the Claude Console.